Tomás teaches an evening web development course and wants to show students an AI chat app without spending the lesson building message bubbles and input boxes. He needs an example where the chat itself comes ready-made.

The copilot-kit-ag-ui quickstart in the anthropics/claude-quickstarts repository has no custom chat code. The class `ManagedAgentsAgent`, from the adapter package `@ag-ui/claude-managed-agents` that connects Claude Managed Agents to the AG-UI protocol, is a plain AG-UI `AbstractAgent`. The quickstart registers it in a self-hosted `CopilotSseRuntime` and renders the conversation with CopilotKit's stock `CopilotChat` component inside `CopilotKitProvider`.

Tomás can put two files on the projector. `server/src/index.ts` holds the whole integration on Express, including CORS from `ALLOWED_ORIGINS` and static serving of `web/dist` when the frontend has been built. `web/src/App.tsx` holds the frontend.